On a video call, a developer for a wedding-venue group on Claude Enterprise is guiding the organization's primary owner, who has never issued a credential. The goal is to pull staff adoption numbers into an internal report through the Claude Enterprise Analytics API. Only the primary owner can perform the setup, so the developer reads out the steps:

1. Open the API settings page in claude.ai at https://claude.ai/admin-settings/api-access, found as **API** under **Organization settings**.
2. Turn on the **Analytics API** toggle.
3. In the **Keys** section, click **Create key**.
4. Give the key a name and select the `read:analytics` scope.
5. Click **Create**.
6. Copy the displayed secret and store it in the company's secrets manager.

The result is an Analytics API key. The developer passes it in the `x-api-key` header, alongside `anthropic-version`, when calling endpoints under `https://api.anthropic.com/v1/organizations/analytics/`.